Dele is a freelance bookkeeper who has opened the Instructions for Claude field in Settings, the account-wide place for guidance that applies to every conversation, and is staring at an empty box. He is unsure what is worth writing.

Four kinds of content fit well there:

- Preferred approaches or methods, such as wanting reconciliations walked through step by step.
- Common terms or concepts he uses, such as the shorthand he has for recurring client categories.
- Typical scenarios he encounters, such as month-end closes for small retail shops.
- General communication instructions, such as asking for short answers with totals stated first.

Since everything in this field is applied to all of Dele's chats with Claude, he should stick to guidance that makes sense across his whole practice.